An acceptance rate for Claude Code's Write tool can be computed from two counts in the Claude Code Analytics API: 8 accepted proposals and 1 rejected proposal give 8 out of 9. The same pair of `accepted` and `rejected` counts exists for Edit, MultiEdit and NotebookEdit. They are stored under `write_tool`, `edit_tool`, `multi_edit_tool` and `notebook_edit_tool` in the record's `tool_actions` object. In Python, with `record` as one parsed record:

```python
write = record["tool_actions"]["write_tool"]
total = write["accepted"] + write["rejected"]
rate = write["accepted"] / total if total else None
```